**Diagnosing a lenient grader or a broken harness**

Two symptoms show that an eval for a Claude API application cannot yet be trusted. When empty output, a constant answer or the majority class gets through without failing, the scoring accepts too much and the grader is too lenient. When the reference answers themselves fall short of passing, the defect lies in either the harness or the grader. The null baseline is the control that reveals the first symptom, and the oracle reveals the second.